**Troubleshooting questions for Claude Code 2.1.305 and 2.1.307**

The answers come from Anthropic's changelog for Claude Code, its agentic coding tool.

*I pressed `y` at the `/artifacts` delete confirmation and it was not accepted. Why?*
Version 2.1.305 changed the keys, and neither `y` nor `n` answers the prompt any longer. Press 2 to delete, press 1 or Enter to keep, or press Esc to cancel.

*Voice dictation in VS Code stopped while I was still composing. Is my text gone?*
No. Dictation ends by itself in two cases: 15 seconds pass without recognized speech, or the 2-minute limit arrives. Since 2.1.307 the extension shows a notice on the microphone button that gives the reason and says that the text so far is kept.

*A plugin that Claude Desktop mounts by path seems to have lost its `allowed-tools`. What changed?*
Check whether your organization's managed settings set `allowManagedPermissionRulesOnly`. From 2.1.305 on, plugins mounted by path from Claude Desktop do not keep their `allowed-tools` under that setting.

*My unattended job is waiting on a usage limit that has already been lifted. Can Claude Code detect that?*
Unattended retry mode is the mode tied to `CLAUDE_CODE_RETRY_WATCHDOG`. Version 2.1.305 added a companion variable, `CLAUDE_CODE_RETRY_WATCHDOG_USAGE_LIMIT_RECHECK_MS`, so that this mode notices a usage limit that was lifted ahead of its reset.